Negotiated pricing with Anthropic took effect this morning for a pharmacy refill app. An hour later, the engineer in charge searches the Claude Console for the place to accept the healthcare agreement, finds nothing, and starts drafting a bug report.

The delay is expected. On Claude Models on Google Cloud (Anthropic managed), the **HIPAA compliance** card, where HIPAA readiness is enabled, can take a day or more to appear after negotiated pricing takes effect.

While she waits, she can confirm the other two requirements: the organization has no zero data retention (ZDR) arrangement, and she is opening the Claude Console with the `roles/claude.admin` role. If the organization doesn't meet the requirements, or if the card still doesn't show up, the next step is to contact her Anthropic account representative or the Anthropic sales team. Once enabled, HIPAA readiness is permanent.